`references/contact-signals-guide.md` is the reference file listed by the contact-research skill in the partner-built Common Room plugin (anthropics/knowledge-work-plugins). The skill describes it as holding three things: full field descriptions, a Spark persona guide and conversation starter principles. Spark is Common Room research that assigns a persona to a contact: Champion, Economic Buyer, Technical Evaluator, End User or Gatekeeper.